The developer at a regional newspaper has organization owner rights in Claude Enterprise and two chores. One is pulling newsroom activity into a dashboard. The other is helping a sister radio station, a separate organization, do the same and automate its staff invitations.

Only the first chore is within her reach. When an organization owner creates an Enterprise Admin API key, two limits apply: the key must be for their own organization, and the only scopes (permissions on the key) they can select are Compliance API scopes. She can pick `read:compliance_activities` to read the newspaper's Activity Feed, which works only while the Compliance API is on.

A key for the radio station breaks the first limit, and `write:members` for invitations breaks the second. Both requests go to the primary owner, who can select any scope.